A drone-photography scheduler written in Python needs Claude to check conditions before a shoot. Its author has never written JSON Schema and assumes she must learn it before going further.

She can skip that step with the `@beta_tool` decorator from the Anthropic Python SDK. It defines tools for the beta tool runner, which executes them when Claude asks. The decorator inspects the function's arguments and docstring and derives the schema from them.

```python
import json
from anthropic import Anthropic, beta_tool

@beta_tool
def get_weather(location: str, unit: str = "fahrenheit") -> str:
    """Get the current weather in a given location.

    Args:
        location: The city and state, e.g. San Francisco, CA
        unit: Temperature unit, either 'celsius' or 'fahrenheit'
    """
    return json.dumps({"temperature": "20°C", "condition": "Sunny"})
```

Her part is to supply type hints, a summary line, and an `Args:` section explaining each parameter. With the async client, `@beta_async_tool` on an `async def` function takes its place.